`report-pack`, a skill in Anthropic's Small Business plugin, closes interactive runs, and never scheduled ones, with one line on what was delivered, then the most relevant next step and at most two others. The offers are mapped: "cash forecast" runs `cash-flow-snapshot` if the pack raised a cash question, "who owes me money" runs `invoice-chase` if the pulse snapshot flagged overdue AR (accounts receivable), and "build me a report" runs `report-builder` to change what the pack tracks. Three offers is the maximum, and one declined that session is never repeated.